**Error reference: five messages and their checks**

Step 5 of the Debugging Guide for Autonomous Development, "Common Issues and Solutions", pairs error messages with short checklists. The guide is the file `prompts/DEBUGGING_GUIDE.md` in the archived repository anthropics/riv2025-long-horizon-coding-agent-demo. In the entries below, `<backend_port>` and `<frontend_port>` are placeholders for the ports of the application's backend and frontend.

**"Cannot read property of undefined"**
The guide lists three responses: add existence checks, log the object before accessing it, and check async timing.

**"Port already in use"**
Check the port, kill the server process, and then restart the server.

```bash
lsof -i :<backend_port>
pkill -f "node server"
```

**"CORS blocked"**
The checks begin with the backend's CORS middleware. The allowed origins should include `http://localhost:<frontend_port>`. The handling of preflight OPTIONS requests also needs checking.

**"Too many re-renders" (React)**
Three suspects are named. One is a setState call in render, another is the set of useEffect dependencies, which should be verified, and the third is a state update that runs unconditionally.

**"Invalid hook call" (React)**
All three checks concern where a hook is called. Hooks must be at the top level, they should not be conditional, and they must sit inside a functional component.

Of these five entries, "Port already in use" is the one handled with shell commands. The other four are lists of things to inspect, log or add in the application's code and configuration.